**Odd one: a years-old key of ours reads all four organizations under our parent, but the Enterprise Admin API key I made in claude.ai today sees just one. Bug?**

That's expected behavior. An Enterprise Admin API key that you create in claude.ai works for your own organization only. Your older key differs because existing keys from claude.ai or the Claude Console that already work across all organizations keep that access. To give a program new keys for all four, create a key in each organization. The alternative, one new key for everything under the parent, requires the parent organization to be enrolled in Centralized Management and to include a Claude Enterprise organization.